**Q: What are the specs on Claude Haiku 5.5, and is it limited to Anthropic's own API? We're on Bedrock.**

Bedrock is supported. Claude Haiku 5.5 (`claude-haiku-5-5`) launched on October 7, 2026, on the Claude API, Claude in Amazon Bedrock, Claude Platform on AWS, Claude Models on Google Cloud (Google managed), and Claude in Microsoft Foundry.

Anthropic described it at launch as its most capable model tuned for high-volume and latency-sensitive work. Its specifications:

- Context window: 1M tokens
- Maximum output: 128k tokens
- Thinking: adaptive thinking, with the effort parameter

If you're upgrading from Claude Haiku 4.5, test before switching, because code written for that model can break on Claude Haiku 5.5.